**`fonts/`, `assets/`, and `components/`**

`fonts/`, `assets/`, and `components/` are folders in a design system, the set of brand files that Claude uses for designs and decks in Claude Desktop on third-party (3P) 5.11492.0 or later. `fonts/` takes `.woff2`, `.woff`, `.ttf`, or `.otf` files, and only fonts whose license lets you share them. `assets/` takes logos, icons, and pictures, with one folder for each group, and design source files such as `.ai`, `.psd`, and `.tiff` stay out of it. `components/` is optional and holds interface parts, such as buttons, as code.